**Q: Where do I pass the conversation ID in `messages.create()` so Claude picks up where we left off?**

An ordinary call to the Claude Messages API has no stored conversation to resume. The API is stateless: it keeps no conversation state from one request to the next. You continue a chat by placing the whole prior exchange in `messages` and adding the new turn at the end. In the Anthropic Python SDK, a second turn looks like this:

```python
import anthropic

client = anthropic.Anthropic()
response = client.messages.create(
    model="claude-opus-5-6",
    max_tokens=1024,
    messages=[
        {"role": "user", "content": "Suggest a name for a bakery."},
        {"role": "assistant", "content": "How about Rise & Crumb?"},
        {"role": "user", "content": "Give me a slogan for it."},
    ],
)
```

The exception is an application that uses a message thread. Without one, each request must carry the full history.